**Q: Claude clicked "Export" and a file landed on my disk. Which part of the tool result is meant to carry that news?**

Put it in the `browser_state` block. With the browser use tool (`browser_toolset_20260801`) in the Claude Messages API, your application runs the browser and returns `browser_state` to describe open tabs and side effects. A download set off by a click or a navigation becomes an entry in that block's `state_changes` array, attached to the result of the call during which the event took place:

```json
{
  "type": "browser_state",
  "tabs": [
    { "tab_id": "tab-2", "title": "Pricing", "url": "https://example.com/pricing", "active": true }
  ],
  "state_changes": [
    { "type": "download_started", "download_id": "dl-1", "url": "https://example.com/pricing/price-list.csv" }
  ]
}
```

The API converts every entry into one text line for Claude, so your own result text can skip describing the file.